**Two submission paths in the Claude directory submission portal**

The Claude directory submission portal, announced by Anthropic on September 25, 2026, offers two ways to submit a plugin. The first is a single MCP connector, for which the developer points to a remote MCP server. The second is a plugin bundle, for which the developer combines MCP servers and skills, hosts them on GitHub, and submits the repo.